Anthropic's guide "The AI Investment Firm" calls quantitative research a natural fit for Claude Code, and its chapter on front-office quantitative research gives three reasons. Most of a researcher's work consists of writing and running code. The data involved is structured. The feedback loop is a backtest, meaning a test of a trading idea on historical data.